**Q: I changed my Claude plan mid-cycle, and what I had left on the old plan was worth more than the new plan costs. I assume the difference is just lost?**

It isn't lost. With Claude Pro, Max, and Ultra plans purchased on the web, some mid-cycle plan changes leave you in exactly this position: one cycle of the new plan costs less than the value remaining in the old plan's current cycle. The excess is then stored as a credit on your account. You don't have to redeem it, because it is used automatically to pay towards future invoices. When that happens, the invoice shows an "Applied balance" line, indicating that existing account credit paid part or all of it.